**A notification appeared, but the reminder didn't**

Tomás, a translator, asked Claude in a Cowork task to remind him at four to send a draft. Earlier, Claude had asked him which glossary to use, and he hadn't answered. At four, Claude Desktop showed a notification, yet the conversation stayed quiet.

His agency deploys Claude Desktop with its own model provider. In that setup, a reminder that falls due while Claude is waiting for the user in that conversation, for instance for an answer to its question, waits as well. The notification appears because Tomás asked for the reminder himself. Once he answers the glossary question in that conversation, the reminder comes. Had he archived the task before responding, Claude Desktop would have turned the reminder off. Archiving a project's thread has the same effect.